Viewing the versions of a Claude Managed Agents agent on Claude Platform on AWS, through `GET /v1/agents/{id}/versions`, shares its IAM action with `GET /v1/agents/{id}`. Both are authorized by `aws-external-anthropic:GetAgent`, not by `ListAgents`, which serves `GET /v1/agents`. Write operations are split three ways: `POST /v1/agents` needs `CreateAgent`, `POST /v1/agents/{id}` needs `UpdateAgent`, and `POST /v1/agents/{id}/archive` needs `ArchiveAgent`. The CloudTrail event type for these agent routes is Data.